**Turning a failed search request into a message for the agent**

When a search request fails, the agent is better served by text reading "Search failed", the error detail and "Try a different query." than by an exception, which would crash it. To produce that reply in a Python `@tool` handler, the Claude Agent SDK workshop (`anthropics/agent-sdk-workshop`) wraps the request in `try`, calls `raise_for_status()` on the response and returns the message with its `_text_result` helper. The exception class it catches is `httpx.HTTPError`:

```python
async with httpx.AsyncClient() as client:
    try:
        resp = await client.get(...)
        resp.raise_for_status()
    except httpx.HTTPError as e:
        return _text_result(f"Search failed: {e}. Try a different query.")
```